**Turning SSH remote sessions on or off in third-party Claude Desktop deployments**

An admin of a third-party (3P) deployment who wanted SSH remote sessions in the Code tab could, from 2026-08-27, list the permitted hosts, or use `["*"]` for any host. To block SSH even where a device's Claude Code managed-settings file allowed hosts, the admin delivered an empty list through device management or trusted remote delivery:

```json
[]
```

Self-configured installs still followed the device allowlist, and with no value set, SSH stayed off unless that managed-settings file allowed hosts. Claude Desktop v1.40609.0 named this beta key `sshHostAllowlist`.